A news-archive company summarizes thousands of different articles through the Claude API, many of them in batch jobs. The share of input read from the prompt cache is low, and an engineer has spent days hunting for the bug.

There may be none. Low `cache_read_input_tokens` usually prompts a search for a cache-breaker, meaning a change between requests that spoils the shared prefix. Two situations produce low reads without one. The first is a workload whose input is mostly unique per-request payload, which can never cache. Each article here is seen once, so its text falls in that category. The second is misses that are artifacts of concurrent batch requests. Neither is a breaker and neither has a fix. The engineer should rule out both explanations before searching further, and continue only if content that does repeat is missing the cache for some other reason.